Managing Zoom Whiteboard projects through the API involves four scopes that end in `project` and one that ends in `list_projects`. Creating uses `whiteboard:write:project`, getting a single project uses `whiteboard:read:project`, changing its basic information uses `whiteboard:update:project`, and deleting uses `whiteboard:delete:project`. Listing all projects has a separate scope, `whiteboard:read:list_projects`. An `:admin` variant exists for each. The partner-built Zoom plugin in Anthropic's knowledge-work-plugins repository records this in granular-scopes.md, its granular OAuth scopes reference.